Priya, a data analyst, knows a good-looking website when she sees one but has no vocabulary for it. Words like "clean" and "modern" are the best she can manage, and they could describe almost any page. She does have three bookmarked portfolios she wishes were hers.

She can show Claude her taste through uploads. Files that convey aesthetic preferences help Claude understand the direction for a webpage. Screenshots of portfolios she admires, saved as PNG files, serve as design inspiration, and UI code snippets from designs she likes work too. Priya takes screenshots of the three bookmarked sites, uploads the PNGs together with her resume and project descriptions, and tells Claude to use them to understand her aesthetic preferences when it builds her portfolio page.